The audit-support skill in Anthropic's finance plugin lists five indicators of a material weakness, meaning a control deficiency or combination of deficiencies that leaves a reasonable possibility of a material misstatement not being prevented or detected in time. They are: identification of fraud by senior management, of any magnitude; restatement of previously issued financial statements to correct a material error; the auditor identifying a material misstatement that the company's controls would not have detected; ineffective oversight of financial reporting by the audit committee; and a deficiency in a pervasive control (entity-level or IT general control) affecting multiple processes.